**Q: Admin here. A user keeps hitting `UNPACK_FOLDER_BLOCKED` on import. How do I clear it without destroying their export?**

Delete `import-bundles`, the folder in the user's application-data directory where Claude Desktop on third-party (3P) unzips exports. It holds only unzipped copies, and the export files stay where the user saved them. On the user's device:

1. Have the user quit Claude Desktop. Closing the window can leave the app running.
2. Delete `import-bundles`, whether it's a folder, a file, or a link. For a link, delete only the link, not what it points to.
3. Have the user open the app and import the same export file. The app creates the folder again.

If the error returns, send the code and a diagnostic report to your Anthropic representative.